Neither the model's thinking blocks nor binary content such as images can be recovered from session transcripts exported through Anthropic's Compliance API. What remains is what the user typed as prompts, what the assistant answered, and the tool activity. Code that parses transcripts of local sessions (those on users' machines) needs to allow for a stand-in where the binary content was dropped, which takes the form of a placeholder `text` block.